**Matching work to a Claude Code alias**

For most coding and other complex work with several steps, Claude Code recommends starting with `opus`; `best` resolves to that same model. A lighter task with a clear scope fits `sonnet`, and simple jobs where speed and efficiency count fit `haiku`. The hardest, longest-running work calls for `fable`. To go back to your account's runtime default, pass `default` through `/model` or the `--model` flag. These short names are model aliases, and none of them requires a version number.

```bash
claude --model default
```